**Q: Weird one. The tunnel took our CA without complaint, yet not one request gets through. This is MCP tunnels on Claude Enterprise. Where would you look first?**

Look at whether the certificate authority (CA) you uploaded is really a root. One possible cause of this symptom is an intermediate CA, meaning one that another CA signed. An intermediate passes the upload with no error, and then each request fails when the tunnel has no other CA.

A Claude Enterprise MCP tunnel needs a private, self-signed root that is dedicated to the tunnel. If yours turns out to be an intermediate, supply a root of that kind. Other causes are possible too, because a clean upload never proves that a CA meets every requirement.